# How to print an agent's replies from a C# console app

Claude Managed Agents is a beta feature. In the C# SDK its methods sit under `client.Beta` and add the beta header for you. These steps assume that `session` holds a session you have already created, which is one run of an agent in an environment.

1. Import `Anthropic.Models.Beta.Sessions.Events`, the namespace that contains the event types.
2. Connect first, through `WithRawResponse`. A stream carries only events that happen after it connects. The plain `StreamStreaming` call waits until you begin reading before it connects, so anything emitted in the gap would be missing from the stream.
3. Post the prompt with `Events.Send`, which takes the session ID and an `Events` list.
4. Iterate with `Enumerate()` and test the type of `e.Value`.

```csharp
using Anthropic.Models.Beta.Sessions.Events;

var events = client.Beta.Sessions.Events;
using var stream = await events.WithRawResponse.StreamStreaming(session.ID);

BetaManagedAgentsEventParams prompt = new BetaManagedAgentsUserMessageEventParams
{
    Content = [new BetaManagedAgentsTextBlock { Text = "Explain what a binary search does" }],
};
await events.Send(session.ID, new() { Events = [prompt] });

await foreach (var e in stream.Enumerate())
{
    switch (e.Value)
    {
        case BetaManagedAgentsAgentMessageEvent message:
            foreach (var text in message.Content.Select(b => b.Value).OfType<BetaManagedAgentsTextBlock>())
                Console.WriteLine(text.Text);
            break;
    }
}
```

The agent's words come in `BetaManagedAgentsAgentMessageEvent`. Each item in its `Content` is unwrapped with `.Value`, and `OfType` keeps the text blocks so that `Text` can be printed.

This loop only displays output. A full client also needs an exit condition and cases for tool calls. For those cases, `e.EvaluatedPermission?.Raw()` returns the call's permission as a string such as `"allow"`, `"ask"` or `"deny"`.